**Two request mistakes behind an uncoded 400 in linked billing**

A developer who starts specifying who pays for a Claude API request may get 400 `invalid_request_error` with no error code to explain it. In Claude Platform linked billing (beta), two causes are worth checking. The request may lack the beta header `user-profiles-billing-2026-10-01`, so add it. Alternatively, a field in the billing settings of the request may be absent or invalid, so repair it. Both causes concern `billing_policy`, and only requests that send `billing_policy` need that beta header.